CloudTrail data events give an Enterprise Frontier Safeguards (EFS) bucket a record of each delete made by a role, with the role and its source identity named in the event. They must be turned on for the bucket, and they omit lifecycle expiry. Account access deserves thought as well. Anyone in the AWS account who can create IAM roles, or who holds wide S3 and KMS rights, can read transcripts, review files and file metadata, delete files and cut off Anthropic's access.